# **Connect** in Code for a plugin's MCP server

In the **Code** part of Claude Desktop on 3P, the **Connect** button signs a user in to a plugin's remote MCP server. It sits on the server's row under **Connectors**, reached by opening **Plugins** and selecting the plugin. The button is available only while a local Code session that loads the plugin is running, and the sign-in it creates covers local Code sessions.